**We're keen to get Claude running in our pipeline soon. I figured we could wire up the automation first and sort out approval gates afterwards. Does that order work?**

The order is reversed in Anthropic's AI-native SDLC playbook (August 2026). Its CI/CD play has two prerequisites: Claude in the PR review loop, and hooks as approval gates, a hook being a script that runs before Claude acts and can allow, ask, or block. The stated reason is that the gates must exist before automation accelerates anything through them. For infrastructure, the playbook lists a CI platform with claude-code-action installed or any runner that can call `claude -p`; model access through the API, or Bedrock, Foundry, or Vertex where traffic must stay on the organization's cloud agreement; MCP servers for the deployment targets; and a sandbox profile for agent jobs with no standing production credentials.